OpenShell 0.1.2 is the release that the claude-quickstarts OpenShell demo for Claude Managed Agents was tested with; 0.0.x releases have a different CLI. It is installed and checked as follows:

```sh
curl -LsSf https://raw.githubusercontent.com/NVIDIA/OpenShell/v0.1.2/install.sh | OPENSHELL_VERSION=v0.1.2 sh
openshell status     # expect "Status: Connected"
```

The installer adds a system package, using `sudo` on Linux and Homebrew on macOS. It also starts the gateway, the local service that creates sandboxes and keeps their policies and logs.